**Q: Is there a quick way from the command line to see what the Zoom Windows Meeting SDK wants me to implement and whether my listener class covers it all?**

The Windows Meeting SDK guide in the partner-built Zoom plugin for Claude (anthropics/knowledge-work-plugins) offers `grep` commands for this:

```bash
# List all pure virtual methods in SDK
grep "= 0" SDK/x64/h/*.h

# Find method signature
grep -A 5 "onAuthenticationReturn" SDK/x64/h/auth_service_interface.h

# Verify your implementation has all methods
grep "override" src/AuthServiceEventListener.h        # Should match SDK count
```

The first lists the pure virtual methods, those marked `= 0` that a listener must implement. The second finds a method's signature, here `onAuthenticationReturn`. The third shows the `override` declarations in your own header, `AuthServiceEventListener.h` in the guide's example, and their number should match the SDK's method count.